**Storing every delta, showing only some**

Storage and display need different treatment once a Claude stream has been resumed. Stored blocks take all deltas, replayed ones included, in a buffer created fresh for each response. The screen omits replayed output that the user has seen. A Python sketch for text deltas in the Resumable Messages beta:

```python
blocks = {}  # new for each response
# for each content_block_delta event:
text = event["delta"]["text"]
blocks[event["index"]] = blocks.get(event["index"], "") + text
if not (event["replayed"] and already_shown):
    print(text, end="")
```

The fresh buffer is needed because numbering restarts at 0 with every response, in the field `index`.